**Pairing session: wiring up a beta Claude tool in C#**

Two developers are adding a beta Claude API tool to a program built on the Anthropic C# SDK.

**Priya:** The feature sits behind an `anthropic-beta` header. Where does that flag go?

**Tom:** In `Betas`, a list on the `MessageCreateParams` from `Anthropic.Models.Beta.Messages`. The request then goes through `client.Beta.Messages.Create`.

**Priya:** Our file imports `Anthropic.Models.Messages` and calls `client.Messages.Create` with a `UserMessageParam`.

**Tom:** Those three belong to the non-beta side. For beta, the namespace and the path change, and the message becomes a `BetaUserMessageParam`. Here is the outline:

```csharp
using Anthropic;
using Anthropic.Models.Beta.Messages;

AnthropicClient client = new();

var response = await client.Beta.Messages.Create(new MessageCreateParams
{
    Model = "claude-opus-5-6",
    MaxTokens = 4096,
    Betas = ["<beta-flag>"],
    Messages = [ new BetaUserMessageParam { Content = "..." } ],
    Tools = new BetaToolUnion[] { new BetaSomeTool { ... } },
});
```

**Priya:** Is `BetaSomeTool` something the SDK ships?

**Tom:** No, it stands in for the feature's real beta tool class, just as `<beta-flag>` stands in for the real flag. What carries over is the shape: `Tools` takes a `BetaToolUnion` array and sits next to the other four properties.

**Priya:** I don't know the exact class name. I could write a reflection probe, or dig through the XML docs.

**Tom:** Skip both for now. Type the name that the SDK's naming pattern suggests, since beta tool classes follow `BetaTool*` or a `Beta` prefix, and build. The compiler reports a wrong name, and correcting it from that output gets us to working code sooner than researching type names first.